# Worked example: inspecting a Claude Desktop user's account on a Linux server

An administrator is looking into an engineer's report that Claude Code tasks stop whenever her SSH connection closes. She uses Claude Desktop SSH sessions, which run Claude Code on the server. The administrator surveys the home directory of the user that Desktop logs in as; the same paths apply on a macOS remote machine.

**Installed programs.** `~/.claude/remote/srv/` contains one folder per version of `server`, Desktop's helper program. `~/.claude/remote/ccd-cli/` contains one file per version of Claude Code. Desktop's copies of plugins, skills, and MCP server values sit in `~/.claude/remote/plugins/`.

**Runtime files.** `~/.claude/remote/run/` has the helper's log, the token that Desktop presents to the helper, and the Unix socket `rpc.sock`. Desktop reaches the helper over that socket through the user's SSH connection. With mode 600 on the socket and 700 on its folder, other users apart from root can't connect to it. The helper has no listening network port, although Claude Code and the programs it starts may have some.

**Session data.** The engineer's message attachments are in `~/.claude/uploads/`. Transcripts and other Claude Code data are in `~/.claude/` and `~/.claude.json`. The administrator also notes `~/.ccd/t/`, used for temporary files, since Claude Code and the programs it starts can write outside the main paths.

**The cause.** On this server, systemd-logind's `KillUserProcesses` setting is `yes` and covers the account, so its processes end when the SSH connection closes. The administrator exempts the user with the `KillExcludeUsers` setting so that tasks keep running.